An agent at a growing software consultancy began behaving differently one Monday, and nobody could say who had edited its settings file or when. The team lead wants that never to be a mystery again.

Anthropic's guide "Zero Trust for AI agents" treats this as configuration integrity. Its Foundation tier, the minimum level, is version-controlled agent configurations: store configurations in version control systems, require review for changes, and maintain a history of all changes.

The Enterprise tier, the target for most organizations with significant deployments, is signed configurations with deployment verification. Approved configurations are cryptographically signed, signatures are verified before deployment, and unsigned or invalidly signed configurations are rejected.

The guide's reason is that configuration files control agent behavior, so an attacker with file system access could disable security controls, grant excessive permissions, or alter agent instructions.